**I saved a real Claude Managed Agents webhook yesterday and replayed it in a test today. `unwrap()` fails even though the secret is right. Bug?**

That's the freshness check. For Managed Agents (beta) webhooks, the SDK helper verifies the signature and parses the event in a single call, and it reports an error in two cases: the signature is invalid, or the payload is over 5 minutes old. A day-old capture hits the second case.

Real retries from Anthropic don't have this problem, since the `webhook-timestamp` header is regenerated each time a delivery is retried.

The helper is named `unwrap()` in most Anthropic SDKs, `Unwrap()` in Go and `verify()` in Rust. C# is the one SDK that doesn't have it.